Permission given at connection time decides whether Claude may follow or unfollow prediction market wallets for a user. If the user allows it when connecting, Claude can make those changes to the watchlist in the Polywhaler plugin. The same watchlist is what a user asks about to see the followed wallets and the points on which those wallets agree.